February 16, 2027, at 10 AM Pacific Time (18:00 UTC) is a cutoff for every organization that uses Claude Desktop on 3P. Until then, actions that the model provider doesn't review are reviewed by Claude Code, the software running Claude Desktop's sessions. In announcements, "server-side checks" refers to the provider's review. The term "client-side checks" refers to what ends at the cutoff: Claude Code's built-in safety check.